Custom tools get their results from your client, even when the caller is a subagent in a Claude Managed Agents (beta) multiagent session. The session-level stream (the primary thread) receives a cross-posted `agent.custom_tool_use` event for the subagent's call. Once you have the output, identify the call with `custom_tool_use_id`, which C# and Go write as `CustomToolUseID`, PHP as `customToolUseID`, and Java as `customToolUseId`. The event that carries the output back is `user.custom_tool_result`.